**Claude Cowork vs. regular chat: what's the difference, per Anthropic's nonprofit webinar?**

The difference is handing off work. Anthropic's on-demand webinar "Cowork for Nonprofits" describes Claude Cowork as "Claude you can hand off work to, not just chat with." As Anthropic explains it there, the user tells Cowork what is needed and points it at the source material for the job. The emphasis is on giving Claude a piece of work to take on, beyond the back-and-forth of a conversation. Anthropic lists the webinar among its nonprofit resources, tagged under Claude for Nonprofits and Claude Cowork.